On his laptop, a developer of a property-management tool has `AWS_PROFILE` pointing at a profile for an IAM role. His program, which starts maintenance-dispatch agents through Claude Managed Agents on Amazon Bedrock (beta), cannot obtain the role's credentials.

The first remedy is upgrading the SDK to its latest version. If the client still can't get the credentials, AWS CLI version 2 can export them from the profile into the shell. He substitutes his own profile's name for `my-profile`:

```bash
eval "$(aws configure export-credentials --profile my-profile --format env)"
```

From then on, the exported credentials outrank `AWS_PROFILE` in that shell, so changing `AWS_PROFILE` there won't override them. Once they expire, he takes two steps: he runs the same command again, and he restarts his program.